A client that drives a Terraform-defined Claude agent has to be ready to approve or deny tool calls, because under the `auto` permission policy a call may wait for that answer. The Claude API expresses the policy as `{"type": "auto"}`, while the beta Anthropic provider wants the type as a key holding an empty object. It goes inside the toolset entry, next to the agent's name and model:

```hcl
name  = "Release Notes Writer"
model = { id = "claude-opus-5-6" }
tools = [{ agent_toolset_20260401 = { default_config = { permission_policy = { auto = {} } } } }]
```

These lines form the body of an `anthropic_beta_agent` resource.